A platform engineer at a logistics company wants the pipeline to react on its own when tests start failing more than usual, but she wants a small wobble handled differently from a large jump. Anthropic's AI-native SDLC playbook (Louis Claxton, August 21, 2026) handles this in its Stage 6 closing-the-loop play with a version-controlled config file, `bands.yaml`. A deterministic script compares the metric with its rolling baseline, and the size of the deviation, in standard deviations (σ), picks the response tier.

```yaml
metric: ci_test_failure_rate
baseline: rolling_30d
rules: western_electric
tiers:
  1sigma: { action: log }
  2sigma: { action: diagnose,
            tools: "Read,Grep,Bash(gh run view *)" }
  3sigma: { action: propose,
            routes: [pull_request, runbook:rollback-deploy] }
```

At 1σ the script only logs. At 2σ it invokes Claude read-only to diagnose. At 3σ Claude may act, but only by opening a pull request or triggering the pre-approved rollback runbook. The Western Electric rules let the bands catch slow drift as well as spikes.